**I'm documenting which Claude endpoints our features call. When fine-grained tool streaming is described as ZDR and HIPAA eligible, which endpoint does that cover?**

It covers `/v1/messages`, the Messages API endpoint. That is the only endpoint named as applicable for the data handling status of fine-grained tool streaming, the feature that streams a tool's input unbuffered and unvalidated as Claude writes it.

For requests to `/v1/messages`, two statuses hold. Zero data retention (ZDR) is Eligible, although restrictions apply to Covered Models. HIPAA is Eligible as well. In your notes, tie both statuses to `/v1/messages` and keep the Covered Models condition next to the ZDR entry. You turn the feature on in those requests through the per-tool `eager_input_streaming` field.